# FAQ: my Claude Code customization didn't take effect

These answers cover skills (folders with a `SKILL.md` file, run as `/name`), command files and agents that seem to be ignored.

**I wrote a project skill named `usage`. Why does `/cost` show the old behavior?**
`/cost` is an alias of the built-in `/usage` command. In a local terminal session, an enterprise, personal or project skill can take over a built-in command's name, but never its aliases. `/usage` runs your skill, and `/cost` keeps running the built-in command.

**Why does `/steward` run something I didn't write?**
Three names are off limits where `/ship` is available: `ship`, `ship-local` and `steward`. Claude Code skips any skill or command of yours with one of them and runs the bundled `/ship` or `/steward`. Rename yours.

**I edited an agent file in a directory I passed with `--add-dir` at launch. Why is the session using the old version?**
Only the added directory's `.claude/skills/` is watched. Its `.claude/agents/` and `.claude/commands/` are loaded but not watched, so restart the session after changing a file in either folder.

**Does the Agent SDK follow separate rules for extra directories?**
No. `additionalDirectories` in the TypeScript SDK and `add_dirs` in the Python SDK are passed along as `--add-dir`. Skills, commands and agents in those directories load just as they do with the command-line flag, and they depend on the `project` setting source, which is on by default.